The lifecycle of `claude-sonnet-4-5-20250929`, the dated ID of Claude Sonnet 4.5, ended on Anthropic-operated platforms in two steps. Anthropic deprecated the model on September 30, 2026, notifying the developers who used it, and retired it on November 30, 2026. The ID without a date, `claude-sonnet-4-5`, was part of the same retirement. A retired model is unavailable and requests to it fail. Anthropic recommends `claude-sonnet-5-6` as the replacement, and the Claude Sonnet 5.6 migration guide explains how to move.